The Spend Limits API belongs to the Claude Enterprise Admin API, which is in public beta. It sets per-member overrides programmatically; an override is a spend limit set individually for one member, above or below their group's number. Where overrides multiply, this spares a platform team from entering each one by hand. Group caps, the per-member limits inherited from a group, remain in organization settings.